A resource of type `"file"` mounts an uploaded Files API file into a Claude Managed Agents session. The Claude Cookbook's Python Slack data analyst bot builds one from the uploaded file's ID and the mount path `/mnt/session/uploads/data.csv`. It also appends a sentence with that path to the user's question so the agent knows where to find the data. Here `uploaded` is the result of the Files API upload.

```python
mount = "/mnt/session/uploads/data.csv"
resources.append({"type": "file", "file_id": uploaded.id, "mount_path": mount})
question += f"\n\nThe data is mounted at {mount}."
```